**`async with await sessions.events.stream(...)`: step one of four**

`async with await sessions.events.stream(session.id) as stream:` begins every connection in the Python reference tool loop for Claude Managed Agents (beta; Python 3.11+, `anthropic` 2.19.0+). A status check follows and quits on `"terminated"`, then the history is replayed, then live events are read. Because the stream is already open during the listing, no event falls between the two. `track` is the loop's event handler in this condensed form:

```python
async with await sessions.events.stream(session.id) as stream:
    if (await sessions.retrieve(session.id)).status == "terminated":
        break
    async for event in sessions.events.list(session.id):
        track(event)
    async for event in stream:
        track(event)
```